The resize check in a genealogy archive tool is a single rule: if neither side of a scan exceeds 1568 pixels, treat Claude's coordinates as exact. A 1075x1520 scan of a parish register passes that rule, yet the boxes around names are all misplaced.

The rule misses the second limit. On the Claude API's standard tier, which covers all models other than Claude 4.7 and later, an image must fit within 1568 px on the long edge and also within 1568 visual tokens. Visual tokens are `ceil(width / 28) * ceil(height / 28)`, so this scan costs 39 × 55 = 2145. Claude therefore downscales it to 924x1307, although both original sides are under 1568.

The check needs to test tokens as well as edges. The developer can then send the scan at 924x1307, or scale returned coordinates from that size back to 1075x1520.